**Cost as the goal: six levers in sequence**

The cost-focused loop of `/claude-api hillclimb` applies when reducing cost is itself the goal for a Claude-powered app, not merely a spending ceiling on the eval loop. It searches levers in this order:

1. Caching health
2. Prompt audit
3. A model × effort staircase walk
4. A prompt climb on the frozen model
5. A down-left re-probe
6. A registered joint confirm

Alongside that order, the loop uses pre-registered adoption gates and stopping rules specific to cost.